**Q: So I've got a long PDF with tables scattered over lots of pages, and honestly I just want them all in one spreadsheet. Does the `pdf` skill from Anthropic's research-agent demo have a recipe for that?**

It does. The claude-agent-sdk-demos `pdf` skill's advanced table extraction pairs pdfplumber with pandas:

```python
import pdfplumber
import pandas as pd

with pdfplumber.open("document.pdf") as pdf:
    all_tables = []
    for page in pdf.pages:
        tables = page.extract_tables()
        for table in tables:
            if table:  # Check if table is not empty
                df = pd.DataFrame(table[1:], columns=table[0])
                all_tables.append(df)

# Combine all tables
if all_tables:
    combined_df = pd.concat(all_tables, ignore_index=True)
    combined_df.to_excel("extracted_tables.xlsx", index=False)
```

Each non-empty table becomes a DataFrame, the pandas table object, with its first row (`table[0]`) as the header and the remaining rows (`table[1:]`) as data. If any tables were found, `pd.concat` combines them and `to_excel` exports the result to `extracted_tables.xlsx`.